`last_sync_ended_at` and `last_sync_read_sha` both describe a plugin marketplace's synchronization in the Claude Enterprise Plugins API, and both say less than they appear to. The first is the time at which the latest attempt finished, whether it succeeded or failed. For a connected repository that has not synchronized yet, it is the time the marketplace was created. The second is the commit that the last synchronization read from the repository, which is not necessarily the commit behind the plugin versions served to members.